Encoding the same 80-page tournament rulebook for every question feels wasteful to the developer of an esports referee helper, which calls Claude through Microsoft Foundry. The idea is to store the rulebook once and mention only its identifier afterward.

That pattern is a `file_id` source, in which the `document` block points to a PDF uploaded with the Files API. Microsoft Foundry offers PDF support for all Claude models through the Messages API, with one condition: `file_id` sources need a Hosted on Anthropic deployment. The developer therefore checks the deployment type first. On a Hosted on Anthropic deployment, the block can look like this, where `file_upload` is the result of the upload:

```python
{
    "type": "document",
    "source": {"type": "file", "file_id": file_upload.id},
}
```

On any other Foundry deployment, a `file_id` reference is not an option, and the helper keeps sending the rulebook as base64 data in the request.